**To take someone out of an RBAC Group with Claude's organization API, I just DELETE the group's `/members` path, and that works for SCIM groups too, doesn't it?**

Both parts need correcting. The path for removing a User from an RBAC Group ends with that user's ID, after `members`:

```
DELETE /v1/organizations/rbac_groups/{rbac_group_id}/members/{user_id}
```

So the request needs two values: the group's `rbac_group_id` and the person's `user_id`. As for SCIM groups, meaning groups provisioned by an identity provider (source type `"scim"`), their membership cannot be modified via the API, so this call cannot remove a User from one of them.